A variant's `suspicious.note` in the hillclimb state schema (v2) produces a WARNING badge on that variant in `report.html`. Hovering over the badge reveals the text of the note. The effect stops there: the flagged variant is not excluded from tables or charts, so its scores remain visible alongside those of the baseline and the other variants in the eval.